A value pulled from a clinical note counts as trustworthy under two conditions: the quoted span was found verbatim in the note (`span_verified`), and any check defined for that field passed. Supporting a new kind of check takes only one more branch in validation, with the earlier steps left as they are. Both rules come from the clinical-note-extract skill in the healthcare plugin of Anthropic's anthropics/healthcare repository.